**Chat conversation storage in Claude Desktop on 3P**

A Chat conversation in Claude Desktop on third-party (3P) is stored on the device in the same layout as a task. It has two parts. A session state file under `local-agent-mode-sessions/` records the conversation. A working directory contains the transcript, the session audit log, an `uploads/` folder for attached files, and an `outputs/` folder, the scratch space for files Claude creates. Removing both parts removes all of this data.